**Worked example: the staging key went onto the production workspace**

An administrator on Claude Platform is setting up customer-managed encryption keys (CMEK), which are keys held in the team's own key management service (KMS). She has two keys, one meant for staging and one for production. By mistake, she attaches the staging key to the production workspace. What can she still change?

*The attachment?* No. The key moved from Not attached to In use, the state in which Claude reads and writes the team's data, and no step leads back. An attached key can't be removed or replaced.

*Which data does the key cover?* It protects data written after it takes effect, so new production data falls under the staging key.

*The retention setting?* Also fixed. On Claude Platform, attaching a key locks the workspace's data retention setting, and the team had planned to adjust that setting next month.

*Claude's record of the key?* Archiving the workspace and then choosing **Delete encryption key** in the Claude Console won't work. The record can be deleted only while no workspace uses the key, and archived workspaces count. Where deletion is allowed, it can't be undone.

*Where traffic goes?* This she can change. A workspace can't switch keys or return to having none, but she can create a new workspace, settle its retention setting, attach the production key, and move traffic to it. A new workspace with no key is also allowed.

The same slip on Claude Enterprise would have no such exit. There the key is added to the whole organization, and there's no way to change keys or stop using CMEK within it.